Ports 8088 and 3007 have separate jobs in the Agent Battle ("Claude Plays Minecraft") workshop. Requests that read the bot's state or send it actions go to the Express API on 8088. Someone who wants to watch the bot move opens the viewer at http://localhost:3007. Inside the Minecraft world, the mineflayer bot appears as the player "claude". All three pieces, the bot, the API and the viewer, come from one file in the workshop's `bot/` directory: `bot.js`.